System prompt logging instructions are a way to make a Claude Managed Agents (beta) agent describe its own work. You add text to the agent's system prompt that asks for a summary of what it did and what it found, for example:

```text
When you finish, summarize the actions you took and what you found.
```

The resulting summary gives you the agent's account of the session, which you can read next to the tool results and any `session.error` events while debugging.